A development container for a chess-tournament pairing service already ships a Go toolchain, pinned long ago. Its owner wants to add Anthropic's command-line tool, `ant`, for working with Claude Managed Agents (beta), and would like it compiled from source with that toolchain.

`go install` does this, provided Go is version 1.26.11 or later. She checks the pinned version first and upgrades it if it is older. Then:

```bash
go install github.com/anthropics/anthropic-cli/v2/cmd/ant@latest
```

The resulting binary is placed in `$(go env GOPATH)/bin`. If the container's `PATH` doesn't include that directory yet, she adds it:

```bash
export PATH="$PATH:$(go env GOPATH)/bin"
```

Note the `v2` segment in the module path and the `cmd/ant` ending; both belong in the command exactly as written.